`profiler` is one of three tiers in the Meeting Prep Agent managed-agent template in Anthropic's anthropics/financial-services repository, alongside `news-reader` and `pack-writer`. It does not touch untrusted documents, which in this template means client-provided documents and inbound emails. Its tools are `Read` and `Grep`, and it is the only tier with connectors: CRM and CapIQ (read-only).